**Our CI job downloads the Claude Desktop configuration through the Admin API without trouble, but the step that uploads it fails with 403. Same key for both. What's going on?**

Reading and writing need different scopes, which are permissions selected when the Admin API key is created. On the `desktop_config` endpoint, `read:desktop_config` lets a key read the Enterprise Admin Console configuration, and `write:desktop_config` lets it replace that configuration. A `403` has two possible meanings: the key lacks the scope this request needs, or it isn't an organization-level key. Since your reads succeed, the write scope is the first thing to check. The Primary Owner can create a key with both scopes under **Organization settings > API** at claude.ai, in the Claude Desktop deployment's organization.